**Q: Our admins run Claude Desktop on 3P. Where do artifact and file previews actually load from, and can we point them at a different server?**

By default, Claude Desktop on 3P (the app running in third-party mode, against an inference backend chosen by your organization) loads artifact and file previews from www.claudeusercontent.com. To use another server, set the managed-configuration key `userContentRendererUrl`, shown in the app as "Artifact preview iframe origin". Its value is a string holding the HTTPS origin of the server that previews should load from. The key has been available since version 1.24012.0. It can be set in an MDM profile or the local configuration file, returned from a bootstrap server, or set in the Admin Console. Leaving it unset keeps the www.claudeusercontent.com default.